Amounts in a `/v1/organizations/cost_report` response are in USD and use the lowest currency unit, cents. Each one arrives as a decimal string, so a value of `"2500"` means 2,500 cents, or $25.00. Code that consumes the report needs to parse the string and treat it as cents, not dollars. The endpoint is the Cost API, part of Claude Platform's legacy Usage and Cost API, which is supported for Claude Console organizations and requires Admin API credentials.